Jasmine, an account executive, has a prospect's confidentiality agreement and a demo scheduled soon. She isn't a lawyer and would like to know whether she has to wait for legal.

NDA triage in the Commercial Counsel plugin, part of Anthropic's claude-for-legal repository, is built for self-serve use by non-lawyers like her. Its `nda-review` skill sorts non-disclosure agreements into GREEN, YELLOW or RED so that legal only reads the ones that need it. The `/commercial-legal:review` command, followed by a file name, reviews an NDA against the team's playbook of contract positions.

A GREEN result means "route to signature." The triage has a firm limit: it does not negotiate. Jasmine can use it to sort the agreement before pinging legal, but it will not bargain over terms with the prospect.